**Two answers for one tool call: which wins in the Managed Agents reference loop?**

More than one party can answer a paused tool call in a Claude Managed Agents session, such as another client or an earlier run of the same process. The asyncio reference loop for custom tools in the Python SDK (beta; Python 3.11+, `anthropic` 2.19.0+) accepts whichever `user.tool_confirmation` was processed first, regardless of sender. If an allow is processed and a deny follows, the deny does not replace it. One dictionary method on the per-call `states` map enforces this, `setdefault`:

```python
states.setdefault(event.tool_use_id, event.result)
```